A request to fill in a three-statement template does not by itself lead Claude to add profitability margins or credit metrics. One of two conditions has to be met first: a prompt from the user, or an explicit requirement in the template. Absent both, Claude leaves out the margin analysis that would appear on the Income Statement tab and the credit analysis that would appear on the Balance Sheet tab. The rule is written into the 3-statement-model skill in Anthropic's anthropics/financial-services GitHub repository.